A school librarian is helping a colleague plan two lessons, one on a nineteenth-century public-domain speech and one on a recent, copyrighted short story. Will both texts arrive printed with the materials? Under the English language arts mapping in Anthropic's `k12-lesson-plan-creation` skill (GitHub repository anthropics/k12-teacher-skills), only the speech will. An anchor text, the text a lesson is built around, gets its own key in `lesson.json` when it is reproduced, for example `shared.passage`:

```
{type: "source_card", title, author, excerpt}
```

A text that is teacher-supplied or copyrighted is not reproduced. Instead, the lesson plan names it by title, author and where it lives, both in Materials and in the phase that uses it. For the copyrighted story, the teacher provides the copies.